# Deleting a memory store on Amazon Bedrock: the shape of the endpoint

The Claude API on Amazon Bedrock includes a beta endpoint named Delete a Memory Store. It removes one `memory_store` resource, which the caller identifies by ID. The request uses the HTTP method DELETE on this path:

```
DELETE /anthropic/v1/memory_stores/{memory_store_id}
```

The segment in braces is the endpoint's single path parameter. `memory_store_id` is a string holding the ID of the store to remove, and memory store IDs take the form `memstore_...`.

Two request headers are defined for the call, and both are optional. `anthropic-version` is a string. `anthropic-beta` is an array of AnthropicBeta values.

The operation is permanent in two distinct senses. First, the deletion can't be undone. Second, the ID is retired along with the store, because no other memory store can take it. An application that saved a `memstore_...` value somewhere therefore can't count on a later store appearing under that same ID once the delete has gone through.

On success the endpoint returns a `BetaManagedAgentsDeletedMemoryStore` object. Its role is to confirm that a `memory_store` was deleted.

| Part of the call | Value |
|---|---|
| Method | DELETE |
| Path | `/anthropic/v1/memory_stores/{memory_store_id}` |
| Path parameter | `memory_store_id`, string, `memstore_...` |
| Optional headers | `anthropic-version`, `anthropic-beta` |
| Return type | `BetaManagedAgentsDeletedMemoryStore` |
| Reversible | No |